Stop Work, an endpoint of the Claude API's beta Environments API, stops a work item. Calling it initiates a shutdown of that item, and the shutdown is either graceful or forced. The request uses POST, and its path carries the environment's ID, the work item's ID and the final segment `stop`:

```
POST /v1/environments/{environment_id}/work/{work_id}/stop
```